**Q: I always thought of Claude as a one-person tool. There are five of us working on a campaign, so does each of us need a separate project with copies of the same files?**

One project can serve all five of you. On Claude for Work plans (Team and Enterprise), you can share a project with members of your organization, and multiple members can contribute documents, create chats and work together in the same environment. Chats in the project can be made public so teammates can view them and build on the work. Permissions still apply: members with "Can edit" can update the project's knowledge, while members with "Can view" can chat but cannot make changes.